**Using your own Linux desktop for Claude Science**

To have Claude Science work with software already installed on your Linux computer, code runs on the machine itself in a sandbox, not in a virtual machine, so files have less protection than a virtual machine would give. Confirm that the kernel is 5.14 or newer and the Claude desktop app is 19.28495 or newer. Team and Enterprise members also need an Owner's permission. The switch to turn on in the desktop app is **Let Claude Science run code on this computer**.